Role names first, setup file second, AWS organization policy third: follow that order for one particular activation failure of Amazon S3 External Storage, the Admin API's customer-owned storage in the Enterprise Frontier Safeguards beta. If a new bucket's IAM roles have fixed names (`anthropic-efs-ingest`, for instance), delete the External Storage, register a different bucket name, and use Anthropic's setup file. Otherwise verify that your setup came from that file, and finally see whether a policy blocks Anthropic. The failure is the one whose first `failed_checks` message begins "Anthropic could not assume the verify role".